To get a fresh transcript of a recording that Zoom manages, first export the recording to storage you control, and then transcribe it again with Zoom AI Services Scribe. Work on stored Zoom recordings calls for two skills of the partner-built Zoom plugin used in combination: `rest-api`, at `../rest-api/SKILL.md`, and `scribe`. Both the re-transcription scenario and this pairing are set out by the `scribe` skill in the anthropics/knowledge-work-plugins repository on GitHub.